**Moving a working prototype toward official backing**

Yusuf maintains an Experimental extension for the Model Context Protocol (MCP). Several teams use it, and he wants the project's name behind it. His plan is to announce in the README that it has matured.

A README note grants nothing. Under SEP-3392, "Extension Lifecycle" (created 2026-09-25, Final), entering Beta requires an Extensions Track SEP, and that proposal must include its Security Implications section. Beta is the first stage where the project stands behind an extension, so it gets a full review.

Stable is a separate gate. Yusuf will need a second full SEP review to get there, in which the Core Maintainers judge the evidence from Beta: real usage, independent implementations and conformance. Between those two reviews, changes inside Beta need only Extension Maintainer approval and may be breaking.